**Reminders are stacking up in my agent transcript, one per tool batch. Any way to have only the latest count?**

Yes, use a turn-scoped system message in the Claude Messages API. It is a mid-conversation system message that renders for a single turn and then costs nothing, and you don't delete anything from the history to get that effect. It suits harness nudges sent after each batch of tool results, such as "request independent reads together" or "the user hasn't heard from you in a while," where the model should receive only the newest copy and not every earlier one. Mid-conversation system messages in general need a supported model, for example `claude-opus-5-6`.